`scvi.model.SCVI.setup_anndata(adata, ...)` is the call that the current scvi-tools 1.x API uses to set up a dataset, passed as `adata`. The scvi-tools troubleshooting guide in Anthropic's bio-research plugin singles it out as a key difference from the 0.x releases, where the equivalent call was `scvi.data.setup_anndata(adata, ...)`. The function name stayed the same; its location moved from `scvi.data` to the `scvi.model.SCVI` class.

```python
# 0.x API
scvi.data.setup_anndata(adata, ...)

# 1.x API (current)
scvi.model.SCVI.setup_anndata(adata, ...)
```